**Q: My Claude Code plugin has a Telegram channel, and its server needs a bot token. I obviously can't hardcode mine. How does each user supply their own?**

Declare the token in the channel's `userConfig` and reference it from the MCP server's `env`:

```json
{
  "mcpServers": {
    "telegram": {
      "command": "node",
      "args": ["${CLAUDE_PLUGIN_ROOT}/server.js"],
      "env": { "BOT_TOKEN": "${user_config.bot_token}" }
    }
  },
  "channels": [
    {
      "server": "telegram",
      "displayName": "Telegram",
      "userConfig": {
        "bot_token": {
          "type": "string",
          "title": "Bot token",
          "description": "Telegram bot token",
          "sensitive": true
        }
      }
    }
  ]
}
```

The channel's `server` value matches the `telegram` key in `mcpServers`. Claude Code prompts for the token and substitutes the saved value into `BOT_TOKEN`. Because `sensitive` is `true`, the input is masked and the value goes to Claude Code's credential store instead of `settings.json`.